**Worked example: one product, two cloud platforms**

A team ships a research assistant built on Claude and wants its `web_search` tool limited to a short list of hosts. One deployment runs on Claude Platform on AWS and another on Microsoft Foundry. The feature they need is web domain restrictions, set through `allowed_domains` (only these hosts are reachable) or `blocked_domains` (these hosts are never reachable).

For the AWS deployment, the team has two choices. Claude Platform on AWS belongs to a group with the Claude API and Claude Models on Google Cloud (Anthropic managed). On those three platforms, the Messages API offers domain restrictions as Available and Managed Agents offers them in Beta, each for all models.

Microsoft Foundry gives them one choice. It shares a group with Claude Models on Google Cloud (Google managed), where the feature is Available for all models through the Messages API. Managed Agents does not appear among the supported APIs for domain restrictions on either platform.

Wanting the same approach in both places, the team picks the Messages API and sets `allowed_domains` on the `web_search` tool in each request.

Had the AWS deployment used Managed Agents, the field names would have stayed the same while the lists moved to the `web_search` and `web_fetch` entries of the agent toolset, the agent's configuration of built-in tools. The Foundry deployment would still have used request-level lists in the Messages API, leaving the team with two places to maintain the same domains.